Claude Sonnet 5.5 belongs to a group of three models, with Claude Opus 5.5 and Claude Haiku 5.5, that have preserved thinking in the Messages API on every listed platform. Preserved thinking decides which thinking blocks from earlier turns the model can use when you send them back. The platforms are the Claude API, Amazon Bedrock, Amazon Bedrock (bedrock-runtime), Claude Platform on AWS, Claude Models on Google Cloud (both Anthropic managed and Google managed), and Microsoft Foundry (both hosted on Anthropic and hosted on Azure).